**Q: Our codebase runs on Trio rather than asyncio. A colleague says the Python Claude SDK for agents is tied to asyncio. True?**

Your colleague is describing early releases. Version 0.0.17 of the Python Claude Code SDK, renamed the Claude Agent SDK in 0.1.0, removed the dependency on asyncio specifically for compatibility with Trio, the async library your codebase uses. The asyncio dependency applied to versions before 0.0.17.

One related async constraint arrived afterward: from version 0.0.22, `ClaudeSDKClient`, the class for bidirectional streaming conversation, could no longer be run in different async contexts. Keep each client within a single async context in your Trio application.